**Worked example: logging who said what in an Amazon Bedrock session**

Suppose an operator wants one log line for each user message in a Managed Agents session on Amazon Bedrock, showing the time, the sender and the text. The data comes from the beta Stream Events endpoint, which is opened with a GET request to `https://bedrock.$AWS_REGION.amazonaws.com/anthropic/v1/sessions/$SESSION_ID/events/stream`. The operator fills the AWS region into the hostname and the ID of the session into the path.

Many kinds of events travel on this stream, so the first step is to keep those whose top-level `type` is `user.message`. A sample event of that type has the ID `sevt_011CZkZGPp1iBcp4kaQSihUm` and, besides `id`, carries `content`, `sent_by` and `processed_at`.

The time is the simplest piece: `processed_at` reads `2026-03-15T10:00:00Z`.

For the sender, look inside `sent_by`:

```json
{
  "arn": "arn:aws:iam::111122223333:role/ExampleRole",
  "role_id": "AROAEXAMPLEID",
  "type": "role_actor"
}
```

The value `role_actor` shows that an IAM role sent this message. The operator picks `arn` for the log, and `role_id` is available as a second identifier.

Getting the text takes one more step, because `content` is an array of blocks. The sample's only element is `{"text": "Summarize claim 2291.", "type": "text"}`, so the logger walks the array and reads `text` from blocks of type `text`.

Assembled, the line reads:

```
2026-03-15T10:00:00Z arn:aws:iam::111122223333:role/ExampleRole Summarize claim 2291.
```